**Leadership wants one report covering every project in our Claude Enterprise org. Which Analytics API call gives me that?**

It takes two calls, because the Claude Enterprise Analytics API reports two kinds of project separately:

- `/v1/organizations/analytics/apps/chat/projects` reports classic projects only. A classic project bundles chats.
- `/v1/organizations/analytics/projects` reports the new projects experience. There, a project is one ongoing conversation in which Claude coordinates related work and starts a thread for each task.

No project ID appears on both endpoints, so neither response is a subset of the other. Call both to cover all of your organization's project usage. A classic project that was upgraded can appear on both endpoints, but under two different IDs.